"What is the smallest change that stops us paying full price for identical opening text?" asks a Python developer whose gardening advice service calls Claude Opus 5.6. She also wants to see the token usage afterward.

The answer is automatic prompt caching in the Messages API. It takes one top-level argument, `cache_control={"type": "ephemeral"}`, in the call to `client.messages.create`:

```python
client = anthropic.Anthropic()

response = client.messages.create(
    model="claude-opus-5-6",
    max_tokens=1024,
    cache_control={"type": "ephemeral"},
    system="You advise home gardeners on soil, pests and planting times.",
    messages=[
        {
            "role": "user",
            "content": "Why are my tomato leaves curling?",
        }
    ],
)
print(response.usage.model_dump_json())
```

With this setting, the system caches all content up to and including the last cacheable block. Later requests that begin with the same prefix reuse the cached content automatically, which cuts processing time and cost. The last line prints the response's usage as JSON. In the real service, the short system string would hold the full instructions.